Two identity administrators compare notes while connecting Claude to their agencies' mail and files. One tenant is on Microsoft 365 GCC, the other on GCC High, and both assume a government tenant means a government portal.

For the Microsoft 365 connector for Claude Desktop in Claude for Government, their steps differ. Microsoft 365 GCC, the standard Government Community Cloud, uses the commercial Microsoft Entra service. That administrator registers the app at `entra.microsoft.com` and leaves **Azure cloud** set to **Commercial** on the Config page.

GCC High and DoD tenants use the Azure Government cloud. The second administrator registers the app at `https://entra.microsoft.us` (or `https://portal.azure.us`) instead, then selects the matching **Azure cloud** value on the Config page: **US Government GCC-High** in this case, or **US Government DoD** for a DoD tenant.